The rebuilt containers are in the company registry, yet the Kubernetes deployment at a pet-food subscription business still points at the originals. The developer runs an MCP tunnel in Claude Enterprise with Helm and added a forward proxy's certificate authority (CA) to both images.

Pin the new images in `values.yaml`. Set `repository` and `digest` under `gateway.image` for `tunnel-gateway` and under `tunnel.client.image` for `tunnel-client`, for each image you built. Merge them into the `gateway` and `tunnel` keys that already exist.

```yaml
gateway:
  image:
    repository: registry.example.corp/tunnel-gateway
    digest: <digest>
tunnel:
  client:
    image:
      repository: registry.example.corp/tunnel-client
      digest: <digest>
```

Name a pull Secret under `imagePullSecrets`, and create that Secret ahead of the deployment. Render the chart and confirm that the images show your digests. If this install's files aren't written yet, just record each image's repository and digest for now.